A backend developer's project notes tell Claude to finish every task with `gh pr create`. His company's runner image doesn't include the GitHub CLI, so he needs to know what to write instead.

The runners belong to a Claude Code self-hosted environment (public beta on Team and Enterprise plans) and use Anthropic-managed git, where Anthropic serves git for sessions. With Claude Code v2.1.287 or later in the image, Claude Code can provide a built-in `gh`. Its only command is `gh api`, which calls GitHub's REST API, so a pull request is opened like this:

```bash
gh api repos/{owner}/{repo}/pulls -f title='Fix' -f head='my-branch' -f base='main'
```

He can leave `{owner}` and `{repo}` exactly as written, because the built-in `gh` fills them in for the current repository. Anthropic decides per session whether that `gh` is available.